# Questions and answers on `/ip-legal:takedown`

These answers concern the DMCA takedown skill in the ip-legal plugin of Anthropic's claude-for-legal repository.

**Where does the skill learn about the practice?**
It loads `~/.claude/plugins/config/claude-for-legal/ip-legal/CLAUDE.md`. Copyright registrations, if any exist, come from `## IP practice profile`. The `Approval matrix → DMCA takedown (ordinary)` row comes from `## Enforcement posture`. The work-product header and role come from `## Outputs`, and `## Who's using this` distinguishes a lawyer from a non-lawyer.

**Does it always ask for a matter?**
No. It asks only when `## Matter workspaces` is enabled and no matter is active, and the choice is to run `/ip-legal:matter-workspace switch <slug>` or say `practice-level`. With `Enabled` set to `✗`, the default for in-house teams, the matter machinery is skipped.

**Where are outputs saved, and can matters see each other?**
Outputs go to `~/.claude/plugins/config/claude-for-legal/ip-legal/matters/<matter-slug>/takedown/<slug>/`, or to `takedown/<slug>/` at practice level. Another matter's files stay unread unless `Cross-matter context` is `on`.

**Which fair-use factors does send mode raise?**
There are four. Purpose and character asks whether the use is commercial, transformative, criticism, comment, news reporting, teaching, scholarship or research. The nature of the copyrighted work asks whether it is factual or creative and whether it is published. Amount and substantiality looks at how much was used and whether it is the heart of the work. Market effect asks whether the use substitutes for the original or harms a derivative market.

**Do other countries' regimes work like §512?**
The skill says that they do not. It cites the EU Digital Services Act Art. 16, the UK Online Safety Act and the India IT Rules 2021 among regimes whose required elements, counter-notice mechanics and misuse liability differ materially. Copyright subsistence is multilateral under Berne, but enforcement mechanics vary by jurisdiction.